The survey build prompt in Anthropic's Claude Code Migration Kit (`prompts/05-survey-build.md`) tells Claude to use a workflow and run one scripted survey build: the `[build command]` placeholder's command, over everything, once. Claude then parses the diagnostics into a machine queue, a TSV holding file, module, error code and message. The queue is sliced by module and ordered leaves-to-root according to the dependency map. In the prompt's words, "The error list is the queue; nobody re-derives it by judgment."